**Opening the MCP Inspector from a second machine**

To browse the MCP Inspector at `http://192.168.1.50:6274` from another computer on the LAN, you do not need to edit the origin list. The Inspector's default allow-list of browser origins tracks whichever host it binds, so that URL passes the check once the Inspector is bound to that address. Because it is a specific address and not a wildcard, no opt-in is required either. The one setting to make is `HOST=192.168.1.50`, and authentication should stay on.